**Q: Quick check on zoom-erp-chatbot-sample: the expense ID is baked into each approval button's value, correct?**

Correct. In the approval workflow pattern that the Zoom plugin's Team Chat samples reference shows for this ERP chatbot, the message is headed "Expense Approval Required" and has a `fields` block followed by an `actions` block with two buttons. "Approve" has the value `approve_${expenseId}` and the style "Primary", while "Reject" has the value `reject_${expenseId}` and the style "Danger". Each value therefore carries both the decision and the expense it applies to.

```javascript
{
  "head": { "text": "Expense Approval Required" },
  "body": [
    { "type": "fields", "items": expenseFields },
    {
      "type": "actions",
      "items": [
        { "text": "Approve", "value": `approve_${expenseId}`, "style": "Primary" },
        { "text": "Reject", "value": `reject_${expenseId}`, "style": "Danger" }
      ]
    }
  ]
}
```